A golf resort's developer sees a warning result on a freshly saved tee-time helper for Claude. She concludes that it is blocked and starts writing a loop to watch until the old build is replaced.

Neither step matches how Claude Enterprise plugins behave. A waiting version is one that is stored but held back for its content scan. While scanning is on, it is served only when its `content_scan` reads `completed` with `pass` or `warn`. A `warn` therefore qualifies, and the version is then normally served without anyone choosing it. A passing result looks like this:

```json
"content_scan": { "status": "completed", "assessment": "pass", "reason": null }
```

The loop should be dropped. A waiting version might never be served, for example when the scan fails or an upload cancels the wait, so do not poll the Plugins API for `served_version_id` to match `latest_version_id`.